Halfway through a session, a screenwriting app on Claude Sonnet 5.5 moves from brainstorming scenes to line editing, which needs a new system prompt. Its developer hopes that branching the conversation will spare a full upload.

It won't. The app uses the SDK helper for message threads (beta), where the Messages API holds a conversation server-side for a short time. Starting a new thread from the helper's `params` and calling `fork` both send the complete conversation again in a new create request.

The routes differ in what can be edited out. A fork keeps the `thinking` and `redacted_thinking` blocks, while `params` lets the code remove them from `messages` first. That decides the choice here: on Claude Sonnet 5.5, changing `system` or `tools` makes those blocks invalid, and the create request can return a 400. The developer starts from `params`, strips every such block, and accepts that the model edits without its earlier reasoning.